An application built entirely on a Claude Platform SDK will hit a gap if it needs legacy usage or cost reporting: the SDKs leave out both of the endpoints involved. Those requests have to be made with curl instead. The two endpoints are named `usage_report` and `cost_report`, and they belong to the feature called the legacy Usage & Cost Reports.